A developer running a tabletop-game narrator learns that some of Claude's reasoning was skipped after a model change. He plans to purge those skipped parts from his database, believing they are now dead and might spoil later turns.

He should keep them. In the Claude API, preserved thinking determines which returned thinking blocks a model can use, and a drop applies to that request. The API never changes his messages.

A dropped block also doesn't count as a change to the conversation. That matters because blocks are tied to what came before them, and it means both models' blocks stay valid across the switch. If the game goes from Claude Fable 5.1 to Claude Opus 5.5 and back, Claude Fable 5.1 reads its blocks again. A switch loses reasoning permanently only when the application's code removes it, which is exactly what the purge would do.